**Quick rule of thumb, please: in Claude Managed Agents, which tool calls reach my client and which never need it?**

Sort them by tool type. Built-in tools need nothing from your client, because Claude Managed Agents (beta) runs them automatically inside the session's sandbox. Custom tools are the ones you declare yourself with JSON Schema, and running them remains your client's job.

The trigger for that job is an event. When `agent.custom_tool_use` arrives from the session, your client runs the custom tool. Compare a Messages API loop, where your code iterated over all `tool_use` blocks, ran each tool and looped back with `tool_result` messages. A bash command is now the sandbox's work, while a shipping-quote function that you wrote still executes in your client.